A contractor named Tomasz is filling in test records for a hospital's visit and diagnosis data. He knows that `AMB` marks an outpatient visit, but he cannot remember which address identifies the code list that `AMB` belongs to, or the lists for a condition's status.

These are HL7 terminology code systems, and the fhir-developer skill in Anthropic's Claude for Healthcare plugin gives four of them. They share the prefix `http://terminology.hl7.org/CodeSystem/` and differ only in the last segment:

- `v3-ActCode` for v3-ActCode
- `observation-category` for Observation Category
- `condition-clinical` for Condition Clinical
- `condition-ver-status` for Condition Verification Status

The full Condition Clinical URL is thus `http://terminology.hl7.org/CodeSystem/condition-clinical`. For his outpatient visit, Tomasz writes `Encounter.class` with the v3-ActCode system:

```json
{"system": "http://terminology.hl7.org/CodeSystem/v3-ActCode", "code": "AMB"}
```